**Logging a thread's transcript and continuation point**

For a debug log of an agent on Claude API message threads (beta), two values are useful: everything said so far and the response `id` that the next turn will continue from. The SDK helper exposes both, shown here in Python:

```python
print(thread.messages)
print(thread.previous_message_id)
```

TypeScript renames the second to `thread.previousMessageId`. C# has the properties `thread.Messages` and `thread.PreviousMessageID`, while Go has the methods `thread.Messages()` and `thread.PreviousMessageID()`. Java calls `thread.messages()` and `thread.previousMessageId()`, and PHP calls `$thread->messages()` and `$thread->previousMessageId()`.